**How to call the Claude API from Go with a SPIFFE token provider**

Workload Identity Federation (WIF) lets a workload trade an identity token for an Anthropic access token. Under SPIFFE, that token is a JWT-SVID: a signed JWT whose `sub` is the workload's SPIFFE ID. A Go program can fetch it from the SPIFFE Workload API with go-spiffe, so the spiffe-helper process that writes tokens to a file is unnecessary.

1. Open a source with `workloadapi.NewJWTSource(ctx)` and defer `source.Close()`.
2. Write a provider of type `func(ctx context.Context) (string, error)` that fetches an SVID and returns `svid.Marshal()`.
3. Pass the provider to `option.WithFederationTokenProvider`, then call `client.Messages.New` as usual.

```go
import (
	"context"
	"os"

	"github.com/anthropics/anthropic-sdk-go/v2"
	"github.com/anthropics/anthropic-sdk-go/v2/option"
	"github.com/spiffe/go-spiffe/v2/svid/jwtsvid"
	"github.com/spiffe/go-spiffe/v2/workloadapi"
)
// ...
	const audience = "https://api.anthropic.com"

	ctx := context.Background()
	source, err := workloadapi.NewJWTSource(ctx)
	if err != nil {
		panic(err)
	}
	defer source.Close()

	fetchJWTSVID := func(ctx context.Context) (string, error) {
		svid, err := source.FetchJWTSVID(ctx, jwtsvid.Params{Audience: audience})
		if err != nil {
			return "", err
		}
		return svid.Marshal(), nil
	}

	client := anthropic.NewClient(
		option.WithFederationTokenProvider(fetchJWTSVID, option.FederationOptions{
			FederationRuleID: os.Getenv("ANTHROPIC_FEDERATION_RULE_ID"),
			OrganizationID:   os.Getenv("ANTHROPIC_ORGANIZATION_ID"),
			ServiceAccountID: os.Getenv("ANTHROPIC_SERVICE_ACCOUNT_ID"),
			WorkspaceID:      os.Getenv("ANTHROPIC_WORKSPACE_ID"),
		}),
	)

	message, err := client.Messages.New(ctx, anthropic.MessageNewParams{
		Model:     anthropic.ModelClaudeOpus5_6,
		MaxTokens: 1024,
		Messages: []anthropic.MessageParam{
			anthropic.NewUserMessage(anthropic.NewTextBlock("Hello, Claude")),
		},
	})
```

The `audience` constant has a counterpart on the Anthropic side. The federation rule, which maps matching tokens to an Anthropic service account, should always carry an `audience` matcher with the same value as the Workload API call. Anthropic then rejects SVIDs issued for other relying parties. A rule that lacks the matcher accepts a JWT-SVID minted for any audience.

When the exchange works, it returns an `access_token` that begins with `sk-ant-oat01-`.